**When `enforceAvailableModels` does nothing in Claude Code**

If users cannot select any model by name and turning on enforcement for the Default option changes nothing, check whether the allowlist has zero entries. Claude Code behaves this way when `availableModels` is set to `[]`: choosing a named model is blocked, and `enforceAvailableModels` is inert. Enforcement for Default needs a list containing at least one entry, so the second key below accomplishes nothing.

```json
{
  "availableModels": [],
  "enforceAvailableModels": true
}
```